Since this morning, the PDF workflow in Anjali's internal agent tool has refused to load. The server team confirms that they updated the instructions overnight, while her tool still holds yesterday's checksums. Restarting everything is her current fix.

SEP-2640, the MCP Skills Extension proposal (created 2026-04-23, status Final), gives hosts like her tool a direct recovery path for a stale digest. The host calls `skills/get` with the URI of the skill's `SKILL.md`, or `skills/list` to refresh the whole catalog:

```json
{
  "jsonrpc": "2.0",
  "id": 5,
  "method": "skills/get",
  "params": {
    "uri": "skill://pdf-processing/SKILL.md"
  }
}
```

It then proceeds from the current `resources` set, the list of the skill's files with their digests and sizes. Because that set differs from the old one, any content-bound approval, meaning a user's approval tied to the earlier set, is revoked and cannot be carried over.